On first use, a seller can see what is connected and what each tool unlocks, have their writing style learned and get a starter dashboard from `setup`. The morning view of meetings, soon-closing deals, waiting customer emails and top actions comes from `daily-briefing`. Before a call, `call-prep` supplies attendees, account history and discovery questions. Afterward, notes or a transcript become a follow-up email draft, a team summary and proposed CRM updates through `call-summary`. All four sit in the "Your day" group of Anthropic's Sales plugin.